**`user.message` as the last step of web tool recovery**

Sending a new `user.message` is what continues a Claude Managed Agents (beta) session that emitted `session.error` and returned to `idle` because a previously accepted `web_search` or `web_fetch` setting became invalid. Two repairs come first:

1. Update the session's tools so that the invalid setting is corrected for this session.
2. Update the agent too, so that new sessions begin with the corrected configuration.

After those updates, send the `user.message`. The session does not retry on its own.